# What managed settings can and cannot lock in the Claude Code sandbox

Claude Code's Bash sandbox limits where Claude's shell commands write and which hosts they reach. An organization requires it with managed settings, yet two other parties can still loosen it. Developers do so in their user settings, `~/.claude/settings.json`, or with the `--settings` flag. Repositories do so in `.claude/settings.json` and `.claude/settings.local.json`. Managed settings lock only some sandbox settings, and the keys below are named by their path inside the `sandbox` object.

Two switches reserve an area for the administrator. Setting `network.allowManagedDomainsOnly` to `true` locks `network.allowedDomains`, `WebFetch(domain:...)` allow rules, `network.httpProxyPort` and `network.socksProxyPort`. When the switch is absent, whatever a developer routes through a proxy port of their own bypasses the managed allowed and denied domains. Setting `filesystem.allowManagedReadPathsOnly` to `true` locks `filesystem.allowRead`.

A second group is locked by value. An administrator writes `false` in managed settings for each of `filesystem.disabled`, `enableWeakerNestedSandbox`, `enableWeakerNetworkIsolation`, `allowAppleEvents`, `allowNestedUserNamespaces`, `allowNewRepositories`, `network.allowAllUnixSockets` and `network.allowLocalBinding`.

A third group stays open to additions. Developers can put their own entries on top of the managed entries in these keys:

* `excludedCommands`
* `filesystem.allowWrite`
* `filesystem.ask`
* `network.allowUnixSockets`
* `network.allowMachLookup`
* `ignoreViolations`

Write access has further routes outside those keys. `Edit` allow rules, the `permissions.additionalDirectories` setting and the `--add-dir` flag each let a developer add paths that sandboxed commands can write to.